**Recording leaves, checking deadlines and managing matters**

A new employee leave is entered in the leave register with `/employment-legal:log-leave`. To find deadline alerts and decisions required on leaves that are still open, a user runs `/employment-legal:leave-tracker`. Only multi-client private practices have a use for matter workspaces, which are handled (new, list, switch, close, none) through `/employment-legal:matter-workspace`. The three commands are skills of Anthropic's Employment Counsel Plugin, `employment-legal`, in anthropics/claude-for-legal on GitHub.